**Runbook: adding the compartment condition to an AWS KMS key for Claude Enterprise**

This runbook is for an administrator of a Claude Enterprise organization whose customer-managed encryption key (CMEK) is in AWS KMS. A compartment ID is the value that the key policy's condition lists.

**1. Get the ID.** Claude Enterprise gives the organization a single compartment ID. In claude.ai, under **Organization settings**, open **Data and privacy** (https://claude.ai/admin-settings/data-privacy-controls). Your key appears in the **Encryption keys** section; copy the ID from it.

**2. Prepare the policy.** In your key policy JSON, substitute the statement below for the current `AllowAnthropicCMEKCrypto` statement. Fill in your Anthropic organization ID and the compartment ID.

```json
{
  "Sid": "AllowAnthropicCMEKCrypto",
  "Effect": "Allow",
  "Principal": {
    "AWS": "arn:aws:iam::915198916910:role/anthropic-cmek-client-us"
  },
  "Action": ["kms:Encrypt", "kms:Decrypt"],
  "Resource": "*",
  "Condition": {
    "StringEquals": {
      "kms:EncryptionContext:anthropic:org_uuid": ["<ORGANIZATION_UUID>"]
    },
    "StringEqualsIfExists": {
      "kms:EncryptionContext:anthropic:compartment_uuid": ["<COMPARTMENT_UUID>"]
    }
  }
}
```

The statement allows Anthropic's `anthropic-cmek-client-us` role to encrypt and decrypt, subject to both conditions.

**3. Check whether the key already protects data.** If it does, the policy needs one more statement in addition to this one, so don't save the substitution by itself.

**4. Apply it.** Open the key in the AWS KMS console (https://console.aws.amazon.com/kms) and go to the **Key policy** tab. Click **Switch to policy view** if it is displayed. Click **Edit**, replace the JSON with your key policy, and click **Save changes**.